Chloe publishes several Claude Code plugins and checks them in her build pipeline. Her script scrapes the validator's human-readable text with regular expressions, and it breaks whenever the wording isn't what she predicted.

A machine-readable report removes the need for scraping. Claude Code 2.1.259, released on September 2, 2026, added a `--json` option to `claude plugin validate`, the command that validates a plugin:

```
claude plugin validate --json
```

With the option, the validation report comes out as JSON, which her pipeline can parse with an ordinary JSON parser. Chloe replaces the regular expressions with that parsing step. Since the option arrived in 2.1.259, she also runs `claude --version` on the build machine to confirm that its installed Claude Code is recent enough.